Pub-quiz hosts love a question generator that checks answers against the live internet. It was built on the first-party Claude API, and a new partner wants it moved to Amazon Bedrock. The developer plans to copy the code across and test afterward.

The order should be reversed. A feature that works on the first-party Claude API does not necessarily work on Amazon Bedrock, Google Cloud Vertex AI, Microsoft Foundry or Claude Platform on AWS, so per-platform availability gets checked before the code is written.

Here the check finds a gap. The generator uses the server-side web search tool, which is GA on the first-party API but not supported on Bedrock. An unsupported feature leaves two routes: use the first-party Claude API surface for the answer checking, or solve the problem with a different approach, such as verifying answers some other way.